`result`, `api_error_status` and `errors` are three fields of the Python Agent SDK's `ResultMessage` whose values depend on `subtype`.

- `result` holds the text of the final assistant message on `subtype="success"` and is `None` on the `error_*` subtypes.
- `api_error_status` holds the HTTP status code of the API error that terminated the turn. It is populated only on `"success"`, and it is `None` when the turn ended without such an error.
- `errors` holds loop-level error strings, such as the max-turns message, and is populated only on the `error_*` subtypes.